`cameraModeMirroring` is an option of `zoomSdk.drawParticipant` in the camera mode of the Zoom Apps SDK Layers API. Setting it to `true` mirrors the video for self-view. The Zoom plugin's camera mode guide, in Anthropic's knowledge-work-plugins repository, marks the option as needing v5.13.5 or later and uses it when drawing the user's own video as the background layer.

```javascript
await zoomSdk.drawParticipant({
  participantUUID: myUUID,
  x: 0, y: 0,
  width: rtWidth, height: rtHeight,
  zIndex: 1,
  cameraModeMirroring: true  // v5.13.5+ — mirror for self-view
});
```